Samir runs a small recipe site, and all he knows is that pages load slowly and that "caching" might help. He worries that such a vague request will send the work in the wrong direction.

Phase 1, Discovery, of the Feature Development Plugin's `/feature-dev` workflow exists to understand what needs to be built. In this phase Claude clarifies the request if it is unclear, asks what problem the user is solving, identifies constraints and requirements, and summarizes its understanding for the user to confirm. The README of the plugin, part of Anthropic's `claude-plugins-official` repository, illustrates it this way:

```
You: /feature-dev Add caching
Claude: Let me understand what you need...
        - What should be cached? (API responses, computed values, etc.)
        - What are your performance requirements?
        - Do you have a preferred caching solution?
```

Samir then checks the summary and confirms it.